**Responding to `rate_limit_error`**

`rate_limit_error`, paired with HTTP status 429, tells a Claude Managed Agents (beta) client that it has made too many requests. The response to it is to consult the rate limit headers, which give the timing for a retry. As with other errors from these endpoints, the name appears in the inner `error.type` field of a body that follows the standard Anthropic API error format.